**Which plugins `DELETE /v1/organizations/plugins/{plugin_id}` accepts**

`DELETE /v1/organizations/plugins/{plugin_id}` in the Claude Enterprise Plugins API works on any plugin in a `manual` marketplace. That includes a member's own plugin, even if the member has since left the organization. For a plugin in a marketplace synchronized from Git, the endpoint returns `400`. Such a plugin is removed by taking it out of the repository or by removing the marketplace in claude.ai.